**Q: How do the Zoom Rooms OAuth scopes split up for calendar resources? I want to list them, fetch one, add one to a calendar service and remove one.**

Each of those four operations has its own scope, and all are admin-only in the granular scopes reference of the partner-built Zoom plugin in Anthropic's knowledge-work-plugins GitHub repository.

| Endpoint | Scope |
|---|---|
| List calendar resources by calendar service | `zoom_rooms:read:list_calendar_resources:admin` |
| Get a calendar resource by ID | `zoom_rooms:read:calendar_resource:admin` |
| Add a calendar resource to a calendar service | `zoom_rooms:write:calendar_resource:admin` |
| Delete a calendar resource | `zoom_rooms:delete:calendar_resource:admin` |

No `:master` variant is listed for any of them. Listing and fetching by ID are both `read` actions, but they name different resources.